Each tile in a town council's remote-hearing app should carry a name, a badge for whoever is in charge, and small icons for camera and microphone. Olu, the council's IT developer, needs to know where that per-person information is kept.

A participant in the Zoom Video SDK for Windows is represented by `IZoomVideoSDKUser`, which comes from `session->getMyself()` or from callbacks. The Windows API reference in the Zoom plugin for Claude lists what it offers. `getUserID()` gives the unique user ID and `getUserName()` the display name. `isHost()` and `isManager()` report the person's role. `getVideoStatus()` returns a `ZoomVideoSDKVideoStatus`, the video on/off state, and `getAudioStatus()` returns a `ZoomVideoSDKAudioStatus`, the audio mute state.

```cpp
IZoomVideoSDKUser* user = session->getMyself();
const zchar_t* name = user->getUserName();
bool host = user->isHost();
ZoomVideoSDKVideoStatus video = user->getVideoStatus();
ZoomVideoSDKAudioStatus audio = user->getAudioStatus();
```

Olu draws the badge from the role checks and the icons from the two statuses.